Zoom WebSockets and Zoom RTMS (Realtime Media Streams) serve different purposes, and the Zoom plugin's `setup-zoom-websockets` skill warns against confusing them. WebSockets carry event notifications, namely meeting events and user events, and their use case is reacting to Zoom events. RTMS carries media streams made up of audio, video and transcripts. The skill lists AI/ML and live transcription as the use cases for RTMS.